An email from the Anthropic account team has just reached a developer at a freight-quoting service: Google has enrolled the company's project. She serves Claude to shipping brokers from that Google Cloud project and would like to fire off a first request straight away.

Three things remain before Enterprise Frontier Safeguards (EFS) traffic can start. EFS is the beta feature (Preview, in Google Cloud's terms) that stores retained prompts and responses in a Cloud Storage bucket in the platform's own project. On Claude Models on Google Cloud (Google managed), once the account team confirms enrollment, she should:

1. Turn on the `aiplatform.googleapis.com` service.
2. Enable, in Model Garden, the Claude models that the product will use.
3. Wait 15 minutes before sending any requests.

These steps follow the account team's confirmation, and they are done on the project that calls Claude.